The customer-use organization may differ from the one an admin started in while setting up Enterprise Frontier Safeguards (EFS) for customers on Claude Platform. The Verification Portal can create or link another organization for customer use, and once it does, every remaining step is done in that one. If the company's organization processes protected health information (PHI) and the portal offers no other organization, the admin stops and asks the Anthropic account team.